**Decision guide: how should an MCP client reach its MCP server?**

In the Model Context Protocol (MCP), an MCP server provides tools, and an MCP client is the component that talks to it. The client normally sits inside your application's own server and holds a two-way conversation with the MCP server. MCP is transport agnostic, meaning that this conversation can travel over different protocols depending on your setup.

**The client and the MCP server run on the same machine.** Standard input/output is the transport for the most common MCP setup, in which both components share one machine. For example, your application's server holds the MCP client, a GitHub MCP server runs locally, and the two communicate through standard input/output.

**You want to connect them through a network protocol.** MCP supports this too. The options are:

- HTTP
- WebSockets
- Various other network protocols

The GitHub example works this way as well. Your server still contains the MCP client, and the client talks in both directions with an MCP server for GitHub over WebSockets.

**What stays the same in both arrangements.** The MCP client remains part of your application's server, and messages flow both ways between it and the MCP server. The difference between the two GitHub examples is the channel that carries those messages: standard input/output in the first and WebSockets in the second.